Contract dispute, employment, IP, regulatory / investigation, product liability, class action and other are the seven categories offered for classifying a new matter in the litigation-legal plugin of Anthropic's claude-for-legal repository. Claude is also directed to consult the plugin's practice profile to find typical categories. The classification fills the "Matter type" item of the intake interview, which the `matter-workspace` skill conducts when it sets up a separate workspace for a client engagement.